Operators using Kustomize, plain `kubectl apply` or Argo CD fall back on the Helm instructions when a step for fixing a wrong Claude Enterprise MCP tunnel domain or ID has none for their tool. Docker Compose operators run commands from the deployment directory of the install. These defaults hold unless a particular step states something different. Helm commands are written for `values.yaml`, and an install that was given a different install name puts it, linked pages included, wherever the commands show `mcp-tunnel`.